A warehouse dashboard uploads a fresh stock report every morning so that shift leads can question Claude about it. Each report is relevant for one day. The developer wants it to lapse after 24 hours and wants the dashboard to show when that will happen, without calculating the time in the app.

The Claude Files API covers both needs in the upload call. Passing `expires_in_seconds` sets the lifetime, counted from the upload, and 86,400 seconds is one day. The returned object reports the expiry time in `expires_at`. This example uses the Anthropic Python SDK 0.124.0 or later, with no beta header:

```python
import anthropic
from pathlib import Path

client = anthropic.Anthropic()

temporary = client.files.upload(
    file=Path("report.pdf"),
    expires_in_seconds=86400,
)
print(f"Expires at: {temporary.expires_at}")
```

The dashboard can store `temporary.expires_at` beside `temporary.id` and display it to the shift leads.